An investigator can be tempted to treat sensor readings from just before or after an event as a record of the event itself, or to pick a winner between two equally supported explanations. Both shortcuts are ruled out in the Claude for Manufacturing plugin. A gap in sensor coverage is to be stated openly, with neighbouring data never standing in for the missing window, and tied root-cause candidates are both shown to the reader. The skill that carries these instructions for Claude is `root-cause-capa`.